**`ref` and `path` in `allowedPluginMarketplaces`**

`ref` and `path` are optional fields for entries whose `source` is `github` or `git` in `allowedPluginMarketplaces`, the key that lists plugin marketplaces in Claude Desktop on 3P (third-party deployments). `ref` accepts a commit SHA, a branch or a tag. Left empty, it follows the default branch, though some automatic installs need a full SHA. `path` names the folder that contains the marketplace when that folder isn't the repository root.

```json
{
  "source": "github",
  "repo": "example-org/tools",
  "ref": "stable",
  "path": "marketplace"
}
```